# Troubleshooting: Claude's text reaches the collector although responses are redacted

**Applies to:** the OpenTelemetry export of Claude Desktop on third-party (3P), with `OTEL_LOG_ASSISTANT_RESPONSES` set to `0` in Claude Code's managed settings (supported from Claude Desktop 2.37337.1).

**Symptom:** `assistant_response` events show `<REDACTED>` as expected, yet words written by Claude turn up in other events. The event type points to the cause.

**An agent's final answer in a `tool_result` event.** The session was probably in **Auto mode**, which is how new Code sessions start by default. In that mode, an agent returns its final response as a tool input, and this is true of foreground and background agents alike. If `otlpContentCapture` (the key that lists exported content categories) includes `toolDetails`, the `tool_result` event for the call carries all or part of that response, and the variable has no effect on it.

**Tool arguments in a `tool_result` event.** `toolDetails` captures tool input arguments, and Claude writes those. The event holds that input in whole or in part whatever the variable says.

**A background agent's answer in a `user_prompt` event or on a trace span.** Check the app version. Claude Code feeds a finished background agent's final response into the conversation as a prompt. From Claude Desktop 5.11492.5, a value of `0` puts `<REDACTED>` in that event and, when the beta traces are on, on the prompt's span. Earlier versions can deliver the text in both places.

**Other text from Claude in a `user_prompt` event.** Some of what Claude writes is delivered as a prompt, for example a message sent by Claude from one Code session to another. The variable doesn't redact it.

**What to review:** whether `toolDetails` needs to be listed, and whether every device runs 5.11492.5 or later.